**True or false? Four claims about `/claude-api build-eval` evals**

**"If I leave cost off the metrics list, I can never see it."** False. In an eval built with `/claude-api build-eval`, the runner stores `model` and `usage` for every case no matter which side-channel metrics (per-case measurements such as latency or output length) you chose. Because those two values are already there, a `cost_usd` column can be added afterward.

**"The metrics menu only decides which columns appear."** True. Your selections are written to `_state.json` as `perf_fields` and displayed as columns, and anything left unselected is not shown. Picking cost is also separate from asking for an estimate of what the eval itself will spend; the selection says nothing about that.

**"The variant with higher accuracy is the better one."** Not reliably. When the cases are labeled positive and negative, a single pass-rate conceals how the errors moved. A new prompt can come out ahead on accuracy while catching fewer of the true positives (lower recall) in exchange for being right more often when it does flag something (higher precision). It can also change the false-positive rate, the share of negative cases wrongly flagged. One number shows none of this.

**"Always use the cheapest grader."** Only with a condition attached. The comparison is among methods that really measure what the app's owner cares about, and the least expensive of *those* is the one to use. A programmatic check such as exact match is deterministic and free, which makes it tempting. If the property takes judgment, for example whether a free-form explanation is clear, the savings are no reason to use such a check, and a judge that reads the output is the right tool.